**Getting to a doc's tabs without a mouse in Claude Docs**

Someone typing in Claude Docs who wants to see the doc's tabs has to get out of the text first, which Escape does. Pressing Return (labeled Enter on Windows) on the toolbar control that shows the tabs then brings up the list, and Tab moves focus into it if focus isn't on one of the doc's tabs yet. That control is the doc tabs button. It won't open the list if the list is already displayed next to the text; there, pressing Tab from the doc's toolbar reaches it instead.